**Q: My Zoom app needs to fetch the summary of a meeting and sometimes remove it afterwards. I'm new to Zoom OAuth, so which permissions cover those two calls?**

Zoom calls these permissions granular scopes, and each call has its own. The partner-built Zoom plugin in anthropics/knowledge-work-plugins lists them in its granular OAuth scopes reference. For the endpoint "Get a meeting or webinar summary", it gives `meeting:read:summary`, `meeting:read:summary:admin` or `meeting:read:summary:master`. For "Delete a meeting or webinar summary", it gives `meeting:delete:summary`, `meeting:delete:summary:admin` or `meeting:delete:summary:master`. Both endpoints therefore come in an unsuffixed form plus `:admin` and `:master` variants. The scope names begin with `meeting:` even though the endpoints also cover webinar summaries.